A volunteer treasurer for a community garden has been copying Claude's answers into a spreadsheet cell by cell, then pasting summaries onto slides for the annual meeting.

The Claude apps include Anthropic skills for this work. A skill is a set of instructions, scripts, and resources that Claude loads for a task, and the Anthropic ones are pre-built for creating Excel, Word, PowerPoint, and PDF documents. They activate automatically when relevant, so he can simply ask for an Excel workbook of the year's expenses or a PowerPoint deck for the meeting.

Skills are available on Free, Pro, Max, Ultra, Team, and Enterprise plans. They run in Claude's code sandbox, so **Code execution and file creation** must be on. On Free, Pro, Max, and Ultra, he turns it on under **Settings > Capabilities**, where it may be named **Create and edit files**.